# Decision guide: moving work out of the main Claude Code conversation

Subagents and dynamic workflows both do work outside the main conversation. A subagent is a worker that Claude spawns and that returns a summary to whichever conversation spawned it. A dynamic workflow is a script, written by Claude, that runs many subagents in the background and returns one result. The dividing line is who chooses the next step: Claude does so turn by turn with subagents, and the script does so in a workflow.

**Is the job quick and focused?** Researching a question, verifying a claim, or reviewing a file calls for a subagent.

**Is the context window getting full, or is the intermediate output something nobody needs to see again?** A subagent fits here too. It can read dozens of files or run extensive searches while the main conversation receives only the summary.

**Has the job outgrown a handful of subagents?** Use a dynamic workflow. A codebase-wide audit, a large migration, and a plan drafted from several angles are typical cases. You start one by asking for a workflow in your prompt.

**Should findings be cross-checked before they reach you?** That is the other reason to pick a dynamic workflow.

**Do the workers need to talk to each other?** Subagents can message one another if Claude named them when it spawned them.

**Does the finding belong in a different session of yours?** Ask Claude in the session that has the finding to send it. Delivery happens through cross-session messaging, the feature that lets Claude pass a message from one of your sessions to another.